Hannah, an IT administrator at a publishing house, keeps a hand-typed spreadsheet of the company's Claude keys. It drifts out of date, and she wants to fill each row from a script. First she has to know which columns she can expect.

For each key ID, Anthropic's Admin API offers Retrieve API Key at `GET /v1/organizations/api_keys/{api_key_id}`, called with an Admin API key. It returns an `APIKey` object. The example 200 response holds eleven fields: `id`, `created_at`, `created_by`, `expires_at`, `key_type`, `name`, `partial_key_hint`, `principal`, `scope`, `status` and `type`.

Three of them, `created_by`, `principal` and `scope`, appear in the example as nested objects, so Hannah plans to flatten those into several columns. She leaves out a column for the full secret, since the endpoint never returns the key's secret value.